From Ruby, a prompt goes to Claude Opus 5.6 as an array of hashes with `role` and `content` keys, alongside a model constant and the snake_case `max_tokens` argument. The Messages API call returns a message, and its `content` method exposes what Claude wrote.

```ruby
require "anthropic"

client = Anthropic::Client.new
reply = client.messages.create(
  model: Anthropic::Model::CLAUDE_OPUS_5_6,
  max_tokens: 1024,
  messages: [{ role: "user", content: "Write a short welcome email" }]
)
puts(reply.content)
```

Adding the gem with `bundle add anthropic` makes this code work; it is the Anthropic Ruby SDK, published on RubyGems.